**Have a user ID from our Claude Enterprise org. Quickest way to fetch just that person?**

Use `GET /v1/organizations/users/{user_id}` in the Claude Enterprise Admin API. It returns the single member with that ID, so there is no need to page through the member list. Your Enterprise Admin API key needs the `read:members` scope, the same permission used for listing members.

The Python SDK method is `retrieve`, which takes the ID as its argument:

```python
client = anthropic.Anthropic()

user = client.organization.users.retrieve("user_01AbCdEfGhIjKlMnOpQrSt")

print(f"id: {user.id}")
print(f"email: {user.email}")
print(f"role: {user.role}")
```

The client reads the Admin API key from the `ANTHROPIC_API_KEY` environment variable.